Switching from one Claude model to another does not change the release status of automatic tool looping in Anthropic's SDKs. Whether an application uses `claude-opus-5-6`, `claude-sonnet-5-6` or `claude-haiku-5-5`, the SDK helper that executes tools and carries the agentic loop is a beta feature. That helper is called the tool runner, and beta is its status across the whole model lineup. A developer looking for a model on which it is past beta will not find one.